Breach of contract, in the baseline template of the claim-chart skill in Anthropic's claude-for-legal repository, has five elements drawn from the Restatement (Second) of Contracts and CACI 303, a California pattern jury instruction. They are existence of a contract, plaintiff's performance or excuse for nonperformance, defendant's breach, causation (the breach caused harm), and damages. The template cautions that some jurisdictions separate formation into offer, acceptance, consideration, and mutual assent and require these to be pleaded separately. It also notes that the statute of frauds may add a writing requirement for certain contract types, which is a defense and not an element of the prima facie case.